The customer-research skill in Anthropic's customer-support plugin includes a step called "Handle Insufficient Sources", which applies when no connected sources yield results. Claude is instructed to perform web research on the topic and to ask the user for internal context. One suggested prompt is "I couldn't find this in connected sources. Do you have internal docs or knowledge base articles about this?" Others ask whether the team has discussed the topic before, which chat channels to check, and whether a subject matter expert would know.